High reasoning effort and a 64,000-token advisory allowance for the agentic loop can be requested together from Python. The two settings share the `output_config` dictionary, whereas `max_tokens=128000` is passed separately as a top-level argument. Since task budgets are a Claude API beta, the `betas` list names the header. The Python SDK method here is `client.beta.messages.stream`, opened in a `with` block and followed by `get_final_message()`.

```python
client = anthropic.Anthropic()

with client.beta.messages.stream(
    model="claude-opus-5-6",
    max_tokens=128000,
    output_config={"effort": "high", "task_budget": {"type": "tokens", "total": 64000}},
    messages=[{"role": "user", "content": "Audit this repo for security issues."}],
    betas=["task-budgets-2026-03-13"],
) as stream:
    response = stream.get_final_message()

print(response.usage)
```